A signature that expires roughly 10 seconds after generation can still meet a rule of `exp - iat >= 2 hours` when its issued-at time is backdated. That is why, where such a gap is required, `iat` (issued at) is placed 2 hours in the past while `exp` (expiry) stays about 10 seconds after generation. Both settings are listed as best practices for Zoom Meeting SDK and Video SDK JWT signatures in the authentication reference of the partner-built Zoom plugin in Anthropic's knowledge-work-plugins repository.